# Choosing between Claude Code, chat in Claude and autocomplete

Three kinds of tool can help with code, and they differ in how much of the job they take on.

| Your need | Fit |
|---|---|
| A conversation or a one-off question | Chat in Claude, on the web, in Claude Desktop or on mobile |
| A suggestion for the next few lines as you type | Autocomplete, as in Copilot or Cursor |
| A whole task carried out in your repository | Claude Code |

Claude Code is a coding agent. It reads your repo, edits files and runs commands. Given an instruction such as "fix the failing tests", it opens the relevant files, runs what it needs to run and makes edits across several files until the task is done. Chat in Claude runs on the same models as Claude Code, so the choice between those two is about the shape of the tool.

**Where to run it.** Claude Code is the "Code" tab in Claude Desktop, and it also runs in a terminal or in an IDE. Extensions exist for VS Code and for JetBrains IDEs such as IntelliJ and PyCharm, with the same features embedded in the editor. The easiest start is Claude Desktop: download it, sign in with your plan and open the "Code" tab. Claude Code is built in, so there is nothing more to install.

**Whether you already have it.** Paid Claude plans include Claude Code, and so does Console (API) access. Signing in with a work account handles SSO automatically. A 403 after login usually means that your admin still has to enable Claude Code for the workspace, although a corporate proxy can also cause it.

**What to try first.** Pick a bug that is tedious but not hard, such as a flaky test, and let Claude Code read the code itself.